**Q: Surely the Claude API normalizes requests before checking the prompt cache? Two of ours are logically equivalent, so I expected a hit.**

Logical equivalence isn't what gets compared. The cache key is derived from the exact bytes of the rendered prompt up to each `cache_control` breakpoint, which is the marker that ends a cacheable prefix. If one request emits its JSON keys in a different order, or has one different tool in its list, the two prompts stop matching at the first byte that differs.

Call that position N. Every breakpoint at position N or later is invalidated, even when the text between N and the breakpoint is identical. Compare your two requests byte for byte, find the earliest difference, and make your code produce the same output there every time.